"How old is your child, and how much do they weigh?" is the kind of follow-up a Claude API application should produce when a caregiver asks about a child's dose and supplies neither detail. Claude requests age and weight, not just one of them. The behavior is written into every model's medication dosing block, the `<medical_guidance>` snippet from Anthropic that developers place in the system prompt, including the versions used by Claude Opus 5.5, Claude Haiku 5.5 and Claude Sonnet 4.6.